A community garden coordinator named Luis uses Claude Free to plan planting schedules, and he lets his chats help improve Claude. Rereading an old conversation, he notices he mentioned a few personal details along the way and wonders whether anything screens that kind of content.

Anthropic's protections include screening of this kind. For chats and coding sessions that consumer users on Claude Free, Pro or Max (including Claude Code with those accounts) allow to be used for improvement, Anthropic uses tools and processes derived from its work on privacy-preserving analysis tools, described in its Clio research, to filter or obfuscate sensitive data. Filtering removes such data, and obfuscating disguises it. Luis should not treat this as a reason to share freely: Anthropic recommends being thoughtful about financial information, health records, passwords and confidential documents.